Amazon Bedrock is the only platform where an existing computer use integration built on `computer_20251124` keeps running with Claude Mythos 5.2. Anywhere else, the Claude API included, Claude Mythos 5.2 answers that tool declaration with a 400 error. A developer migrating from Claude Mythos 5.1 on those other platforms has two edits to make: adapt the agent loop to the newer toolset, and declare `computer_toolset_20260801` in `tools` in place of the old entry.